**Why QuickDesign pauses after the first segment**

A mistake in the first clip of a multi-segment talking-avatar video multiplies wasted spend by N, the number of segments, because that clip's audio is carried into all the others. The quickdesign plugin lists the risks as a mispronounced word, off-brand framing, the wrong voice or the wrong avatar identity. Its UGC video pipeline answers this with a hard stop after Segment 1 renders, called the Seg-1 visual-approval gate. The stop holds even in auto mode, since the multiplier is the same however patient the user is; only single-segment plans go without it.